At a consulting firm, two scripts work the same queue of staff asks for more Claude spending. One grants them by team rules, and another, maintained by Dmitri, turns down stale ones. Dmitri needs to know whether a response means "you already did this" or "someone decided the opposite". The deny endpoint of the Claude Enterprise Admin API (public beta, Enterprise plans with usage credits enabled) separates the two cases by status code.

Sending `POST /v1/organizations/spend_limit_increase_requests/{spend_limit_increase_request_id}/deny` for a request that was already approved is rejected with 400 and the message "spend limit increase request is already approved". Sending it for a request that was already denied returns 200 with the existing resource. Dmitri's script can treat the 200 as a harmless retry and flag that 400 message as a conflicting decision.